**Runbook: auditing Claude Tag after connecting a Slack Enterprise Grid**

Use this runbook when a Claude Enterprise organization has connected an Enterprise Grid and needs a current picture of Claude's Slack configuration. It relies on the Claude Tag API, which is in beta, and an Enterprise Admin API key with the `read:claude_tag` scope.

**Step 1. Collect the lists.** Call List Slack Workspaces and List Slack Channels with `include_inherited` set to `true`, read every page, and include the channels stored under the Grid's ID.

**Step 2. Compare workspaces against Slack.** Suppose the Grid has nine workspaces and the API returns seven. Grid workspaces that aren't set up stay out of the list, so review the other two in claude.ai.

**Step 3. Compare channels the same way.** Channels that aren't set up are omitted too, but these need no separate lookup. Each one stores no settings, so fill its row from its workspace.

**Step 4. Mark every channel shared between Grid workspaces.** Reading such a channel under one workspace isn't sufficient. Claude may be on because another workspace has it turned on for that same channel. Sharing also changes which Bundles apply there; a Bundle is a named set of access such as connectors and repositories. Matching targets to a single workspace can therefore misstate the channel's access.

**Step 5. List each Bundle's targets, then look for rules.** Targets are a Bundle's attachments to channels and workspaces. If an administrator attached a Bundle by channel name, through a rule that covers many channels, the targets won't show it. Find those rules in claude.ai and add them to the record by hand.

**Step 6. Flag violations.** Examples are an unapproved channel where Claude is on, or a guest policy of `allow`.